The artifacts space, the dedicated area for viewing and creating artifacts in the Claude app, is opened from the app's sidebar. Anthropic's announcement of June 25, 2025 listed it as available at that time to Free, Pro, Max and Ultra users. Artifacts are the shareable apps, tools and games that people create by describing an idea to Claude.